**Editing the `findings` key in Claude Approvals**

The `findings` key in a Claude Approvals policy holds the list of people who can close a finding by resolving a GitHub review thread. To add or change the list:

1. Edit the `findings` key and merge the change.
2. Five minutes after the merge, reopen the thread if it's still resolved.
3. Have someone on the list resolve it.
4. If the **Claude Approvals** check still doesn't pass, push a fix.